**From previewed decisions to blocked merges, in order**

Turning a policy's previewed decisions into a real merge gate takes more than one edit. The work begins with a merged change that removes `mode: observe` from `.claude/approvals.yml`. Pull requests that are already open then get a rerun, and they should not enter the merge queue before it. Only after that does the check become required in GitHub, and the final task is to verify that a merge actually gets blocked. This four-step sequence is how a repository enforces Claude Approvals.